**Will 650,000 words of council minutes fit?**

A local-news site wants to load ten years of town council minutes, about 650,000 words, into a single Claude Sonnet 5 request. The developer remembers that a million tokens held some 750k words and assumes there is room to spare in the 1M-token context window.

That figure describes models that came before the current tokenizer, the component that splits text into tokens. On the current tokenizer, introduced with Claude Opus 4.7, 1M tokens comes to roughly 555k words, or about 2.5M Unicode characters. The same text now takes more tokens than the older estimate suggests.

By the current ratio, 650,000 words is around 1.17M tokens, which exceeds the window. The developer splits the archive into two five-year halves. Both ratios are approximate, so an upload close to 555k words needs some margin.